**I've got a first call with a new account coming up and I'm fairly new to this. Can Claude do the background research for me?**

It can, according to Anthropic's Claude for sales page. You ask Claude to research the account, and it looks across the web, filings, news and your CRM. The result can be either a one-page account brief or a full account plan, laid out in the format your team uses. Every fact in it is linked to its source, and Anthropic describes the document as ready before the first call.